The "Testing Pattern" in the plugin-dev plugin's command-development skill is a Claude Code slash command that runs tests for one file. Its `argument-hint` names the expected test file, and `allowed-tools` limits bash to npm. The command executes `npm test` inline with the first positional argument, `$1`, then asks Claude to analyze the results and suggest fixes for failures.

```markdown
---
description: Run tests for specific file
argument-hint: [test-file]
allowed-tools: Bash(npm:*)
---

Run tests: !`npm test $1`

Analyze results and suggest fixes for failures.
```